**A minimal `server.json` for a remote server**

`server.json` describes a Model Context Protocol server to the MCP Registry, which is in preview. For a remote server, a minimal file names the schema, gives the server's `name`, `title`, `description` and `version`, and lists the endpoint under `remotes`:

```json
{
  "$schema": "https://static.modelcontextprotocol.io/schemas/2025-12-11/server.schema.json",
  "name": "com.example/acme-analytics",
  "title": "ACME Analytics",
  "description": "Real-time business intelligence and reporting platform",
  "version": "2.0.0",
  "remotes": [
    {
      "type": "streamable-http",
      "url": "https://analytics.example.com/mcp"
    }
  ]
}
```

The URL in the entry must be publicly accessible.